An Anthropic organization can contain named identities that do not correspond to a human, and these are called service accounts. A Terraform configuration that needs the details of one such identity in the caller's own organization reads them through a data source of the Anthropic Terraform provider named `anthropic_service_account`. That provider is beta pre-release software, installed from the Terraform Registry with `source = "anthropics/anthropic"`.